A lead of a Model Context Protocol (MCP) working group may need to bring a new contributor into the organization or adjust who has access within that group. The plan is that leads who are authorized can send the invitation and manage access for their own groups themselves, including for contributors who cannot yet open pull requests. Delivering this capability is one of the initial deliverables of the MCP Infrastructure Working Group.